`"summarized"` is a value for `display` in the Messages API thinking configuration. On Claude Sonnet 5.6 it returns summaries of the model's reasoning along with the progress updates written between tool calls. It is the default on Claude Sonnet 4.6, Sonnet 4.5, Sonnet 4 and Haiku 4.5, but not on Claude Sonnet 5.6, where `thinking` blocks have no text by default. Code migrating from those four models must request it to keep receiving thinking text.